Farm advisers ask a crop-planning agent broad questions, such as comparing rotations across a dozen fields. The agent answers in one pass, and its developer wants it to survey the problem first and then hand pieces to helpers for the rest of the season-planning session.

An orchestration mode on the Claude API serves that goal. It is a session-level switch that you build yourself; Anthropic's Python example runs it on `claude-opus-5-6`. With the mode on, the model scouts each substantive task itself and then fans the work out to parallel subagents by default. The mode is announced through mid-conversation system messages, which need a supporting model and platform.

Cost is the tradeoff. One request can spawn many subagent conversations, multiplying token usage. Turn the mode on for the multi-field rotation study, and leave it off for a quick question about one field.